A civil engineering student named Priya has a capstone report due in three weeks. It needs a literature search, calculations, drafting and proofreading, and she is unsure which parts to give to an AI tool. So far she has decided on impulse, one task at a time.

The competency that fits her question is Delegation, one of the four Ds of the AI Fluency Framework taught in Claude Academy's AI Fluency for Students course. The other three are Description, Discernment and Diligence. Delegation involves three components: problem awareness, platform awareness and task delegation. Handing over a task is therefore only one of the three parts. Priya also needs awareness of the problem she is solving and of the AI platform she is using. The course "AI Fluency: Framework and foundations" gives the full breakdown along with practical exercises.